**How `ant apply` handles a field that isn't in the file**

`ant apply`, available in `ant` CLI 1.30.0 or later, distinguishes three cases for a field absent from a Claude API resource file:

- The file used to set it and the API lets it be cleared: the field is cleared on the resource.
- The file used to set it but the API can't clear it: the current value stays.
- The file never set it: the current value stays.

Only the first case changes the resource.